**Worked example: who does what when a recipe app adopts App Attest**

A two-person team is building an iPhone recipe app that calls the Claude API directly from the device. They choose App Attest, which has each installation prove through Apple's service that it is a genuine, unmodified build of the registered app, so no API key ships inside it.

Priya holds the admin role in the team's Claude Console organization and handles registration. On the App integrations page (`platform.claude.com/keys/app-integrations`) she clicks **Create app integration**, enters a name and selects the workspace to bill. She checks that choice twice, because an integration's workspace cannot be changed later and App Attest does not work in a workspace with Anthropic Human Review turned off. After entering the Apple Developer Team ID and the app's bundle ID (an integration accepts up to 32), she creates the integration and copies the client ID, which starts with `clid_`, from the **Overview** tab.

Marco handles the app. In Xcode he adds the **App Attest** capability to the app target under **Signing & Capabilities**. The Swift configuration belongs in Claude for Foundation Models, the Swift package that serves as Claude Platform's library for Apple Foundation Models and includes App Attest among its authentication methods. He passes Priya's value to it:

```swift
.appAttest(clientID: "clid_...")
```

Marco writes no attestation code. On first use on a device, the package requests a challenge from Anthropic, attests the device with Apple's `DCAppAttestService`, and trades the verified attestation for an access token. It requests new tokens as they expire.

The team plans around two limits. The package is in beta, requires the OS 27 betas, and might change its APIs during the beta. App Attest also needs a physical device with a Secure Enclave, so Marco authenticates with an API key when he works in the Simulator.